**Q: Can someone show the full `gateway.yaml` policy list for letting a developer pick between two teams' Bedrock billing in Claude apps gateway?**

Order it as pair policy, single-team policies, then the catch-all, since the gateway applies the first match by default:

```yaml
managed:
  policies:
    - match: {groups: [team-platform-and-data]}
      cli: {availableModels: [platform-claude-opus-4-8, data-claude-opus-4-8], enforceAvailableModels: true}
    - match: {groups: [team-platform]}
      cli: {availableModels: [platform-claude-opus-4-8], enforceAvailableModels: true}
    - match: {groups: [team-data]}
      cli: {availableModels: [data-claude-opus-4-8], enforceAvailableModels: true}
    - match: {}
      cli: {availableModels: [claude-opus-4-8, claude-sonnet-4-6], enforceAvailableModels: true}
```

The team ids are entries under `models` that point at each team's Bedrock application inference profile. Keep the `match: {}` entry: without it, a developer who matches no policy gets every model in the catalog and can bill either team's profile.